**Why Claude still calls `Agent` in an eval case that never listed it**

Suppose a test case for a Claude Code plugin should run without the built-in `Agent` tool, and its author simply omits that name from the case's allowed tools. When `claude plugin eval` runs the case, the tool remains callable, since an omission from `allowed_tools` removes nothing for `Agent`. On Claude Code v2.1.299 or later, the fix is to name `Agent` explicitly in the case's `disallowed_tools` field, or to drop it across the suite with `--disallow-tools`.